**I assumed I could add `allowedEgressHosts` to our lightweight Claude Desktop policy, the one with just update settings, and users would keep their own provider setup. Is that safe?**

It isn't. Keep `allowedEgressHosts` out of any Claude Desktop profile or policy that doesn't set a connection, such as an inference provider or bootstrap keys. When the key is present and no connection is, the profile replaces the user's configuration, and Claude Desktop starts with nothing to connect to.

You have two working options. Leave the policy lightweight and have users add hosts under **Capabilities > Allowed egress hosts** in the in-app configuration window. Or deploy a profile that holds the whole configuration, connection included, and set `allowedEgressHosts` there.